**Once an Agent Skill triggers, doesn't Claude just read every file in its directory?**

It doesn't. Triggering a Skill causes Claude to read `SKILL.md`, the main instructions file, using bash. The other bundled files are accessed only when referenced. If those instructions point to something else, such as a `FORMS.md` guide or a database schema, Claude issues additional bash commands to read it. The task matters as well: with a custom `pdf-processing` Skill, a request to extract and summarize text involves no form filling, so Claude leaves `FORMS.md` unread. When you write a Skill, reference each supporting file you want Claude to use.